A checklist borrowed from another project tells the admin of a coffee-roasting co-op to "revoke all tokens, then retire the entry." The admin hunts for tokens on the old connection between Claude and the order system and finds none.

Nothing is missing. A Claude Enterprise MCP tunnel marked "This is a beta tunnel" has no connect tokens or setup tokens, so there's nothing to revoke before archiving it.

Once the tunnel has been replaced and each old install is stopped, an Owner opens the tunnel that has the old domain and selects **Archive** in its three-dot menu. Archiving is permanent, so the Owner should confirm that the domain on the page is the old one and not the replacement's. Deleting the old install's credentials follows as the final step.